**Once my Agent Battle bot has mined out a group of diamonds, I assume more are close by, so it should keep digging along the same tunnel. Is that the recommended approach?**

It is not. The `mining` skill in Agent Battle, the Claude Managed Agents workshop demo in Anthropic's anthropics/cwc-workshops repository, tells the agent to relocate after exhausting a vein, meaning a group of ore blocks. The agent should call `go_near` to reach a position 30 or more blocks away horizontally, at the same y, before it searches again. The skill's reasoning is that diamond veins do not cluster, so tunneling the same corridor repeatedly wastes turns.